**Q: Which headers does the dreams list call take? I've used other Claude API betas and I know each has its own beta string.**

The List Dreams endpoint, `GET /v1/dreams`, accepts three optional headers: `anthropic-version`, `anthropic-beta` and `anthropic-workspace-id`. Anthropic's example requests for this beta endpoint send `anthropic-version: 2026-10-21` and the beta value `anthropic-beta: dreaming-2026-04-21`. Those two appear in the examples for the Claude API, Claude Platform on AWS and Google Cloud (Anthropic managed). The `anthropic-workspace-id` header shows up in the Claude Platform on AWS example, set to `$ANTHROPIC_AWS_WORKSPACE_ID`.